**Q: Got a good prompt for making Claude show where its facts came from?**

Claude Academy suggests this source-grounding prompt, sent in the same conversation after Claude has generated its output:

```text
For each factual claim in your answer, tell me where it came from. Quote the exact passage from the source and include the link or page number. If a claim comes from your general knowledge, label it "unsourced" so I know what to check first.
```

It asks for three things: an exact quotation supporting each claim, a link or page number so you can locate it, and an "unsourced" label on anything drawn from Claude's general knowledge. Begin your verification with the unsourced claims, then compare the quoted passages with the originals.